Anthropic's AI for Science Program supports research across many fields with free API credits: biology/life sciences, chemistry, medicine/healthcare, environmental science, physics, computer science and earth sciences. Other fields qualify for support when they have potential for significant scientific impact. Anthropic has a particular interest in projects where Claude can assist with understanding complex biological systems, accelerating drug discovery, analyzing genetic data, and other life sciences applications.